After prototyping a museum audio-guide chatbot in Python, a contractor learns that the client's production stack is C#, with an older Ruby admin panel beside it. The prototype hands declined questions to a second model automatically, and he fears having to rebuild that by hand in two languages.

He doesn't need to. The prototype uses client-side fallback, beta middleware (code that runs around each request) that retries a refused request on the next model in a list. Seven Claude SDKs include it: Python, TypeScript, C#, Go, Java, PHP and Ruby. The steps are the same in each: add the middleware to the client together with the fallback models, then call the beta Messages method. In Python the class is `BetaRefusalFallbackMiddleware`; each SDK has its own names and options for the middleware, and behavior differs somewhat by language.